A client that computes its own proofs for the Access Transparency log (beta) works from blocks of raw hashes. Under C2SP tlog-tiles, the open format the log follows, each block is a run of SHA-256 hashes, 32 bytes apiece, joined end to end. The Compliance API delivers them as `application/octet-stream`. These blocks are called hash tiles, and you fetch one with `GET /v1/compliance/transparency_log/tile/{level}/{index}`.